Why is the scope fixed when a federation rule is added from the Claude Console's create-tunnel modal window? That window locks the scope of the Workload Identity Federation rule it creates. Tokens minted under the rule can work with the MCP tunnels API: create, list, get, and archive tunnels, reveal and rotate the tunnel token, and register and archive CA certificates. The locked value is `workspace:manage_tunnels`.